A bioinformatician is writing an onboarding guide for new lab members and wants a complete list of the actions that Claude gains once Basecamp Research's biology model is connected.

The EDEN by Basecamp Research connector offers six tools:

- `generate_antimicrobial_peptides`
- `predict_immunogenicity`
- `create_dataset_upload`
- `create_dataset_download`
- `list_datasets`
- `delete_dataset`

The names of the first two match the connector's two capabilities, which are antibiotic design (EDEN-AMP) and vaccine target prioritisation (EDEN-Immunogenicity). The other four are named for dataset operations: upload, download, listing and deletion. EDEN is Basecamp Research's biological foundation model, and the guide should mention that the connector is for research use only.